Suppose a report should include Markdown artifacts only, created in either Claude Code or Chat. On the Claude API's beta Get Artifact Activity endpoint, "either" is expressed by naming the same dimension twice (OR), and "only" by adding a different dimension (AND). Conditions are written as a dimension, a colon and a value, with up to 100 allowed per request. They are sent to `GET /v1/organizations/analytics/artifacts` by repeating the `filter[]` parameter.

```text
filter[]=product:claude_code
filter[]=product:chat
filter[]=artifact_type:text/markdown
```